A thinking allowance of 500 tokens is too small, and one of 3,000 is too large if the output cap is also 3,000. Both fall outside the rule for `budget_tokens` in Anthropic's OpenAI SDK compatibility layer for Claude: with `thinking` of type `enabled`, the number must be 1,024 or more and strictly below `max_tokens` or `max_completion_tokens`, whichever one is present. There is an exception in effect, though not in syntax. Where a model refuses `enabled` on the native Claude API, the layer substitutes adaptive thinking, and the value must be sent yet changes nothing.